**The P/R/O/M Framework in the k12-teacher-skills Evals**

Anthropic's k12-teacher-skills repository on GitHub publishes the agent skills included with Claude for Teachers, along with rubrics for judging the classroom materials that those skills generate. Learning Commons and Anthropic developed the rubrics jointly. Every criterion in them belongs to one of four buckets, and the bucket initials give the framework its name: P for Pedagogy, R for Rigor, O for Output/Formatting and M for Model Scaffolding.

Two paired goals lie behind the buckets. Quality asks whether the output reflects strong pedagogy and appropriate rigor. Usability asks whether the output is formatted and scaffolded so that a real teacher can actually use it.

Pedagogy criteria look for sound instructional design. They cover standards alignment, prerequisite and forward connections, an appropriate instructional model, discourse structures, attention to student struggle, and visual or representational choices. The evals README calls these the criteria most directly grounded in curriculum research and learning science.

Rigor criteria ask whether grade-level cognitive demand has been kept, and they are designed to catch any downward drift in the intellectual work assigned to students. The bucket has three specific checks: grade-level access for all students, critical thinking demanded, and student agency.

Output criteria turn to the artifact itself: correct file structure, appropriate length, separation of teacher-facing from student-facing material, universal design features and teacher rationale notes. A lesson plan can be pedagogically strong and still have limited real-world utility if it runs too long, is confusingly formatted or lacks student materials.

Model Scaffolding criteria set the artifact's content aside and examine how the model behaves in conversation. They check whether it asks for missing information before generating, produces student-facing materials proactively without re-prompting, and offers meaningful follow-up options at the close of Turn 1.